**Q: Checking my understanding of Claude Code's example `settings-hipaa.json`: developers can't wipe out the built-in auto mode rules with lists of their own, correct?**

Correct. The example file, published in the anthropics/claude-code repository for deployment as `managed-settings.json`, pins the value `"$defaults"` in three auto mode lists: `environment`, `soft_deny`, and `hard_deny`. Because of that pin, a developer's own list adds to the built-in entries and can't replace them.

One gap remains. A developer's `allow` entry can still override a `soft_deny` entry, so a soft denial isn't a guaranteed block. The README for the example says to put anything that must always be blocked in `permissions.deny` instead.